# Anatomy of a Skill in the Zoom Plugin

Every skill directory in the partner-built Zoom plugin for Claude (anthropics/knowledge-work-plugins, `partner-built/zoom-plugin`) has one entrypoint, a file called `SKILL.md`. The plugin's contribution guide prescribes its shape:

```markdown
---
name: skill-name
description: |
  Brief description (1-3 sentences).
  Include when to use this skill.
---

# Skill Title

[Content following the template in PLAN.md]
```

The block between the `---` lines is the YAML frontmatter. It carries the `name` and a `description` that runs one to three sentences and says when the skill should be used. A title heading comes next, and the body follows the template in PLAN.md. Frontmatter can also hold optional fields such as `triggers`, `argument-hint` or `user-invocable`. The guide's maintenance checklist, used before merging, asks contributors to verify that all of these fields remain accurate, to confirm they are editing the correct skill or product folder, and to keep `SKILL.md` as the entrypoint.

Two limits govern size and depth. `SKILL.md` stays under 500 lines, with details moved to a `references/` folder. Nesting stops at 3 directory levels, as in `skill/references/file.md`.

Three further guidelines concern content. A skill should include code examples, meaning real, working code that developers can use. It should document gotchas, the guide's word for common mistakes and limitations. It should also link to official sources, and Zoom documentation is the preferred one.